Yuki owns a web agency's Claude organization and wants Claude answering in two Slack channels with guests. In one, a client only asks scheduling questions. In the other, a long-term contractor needs Claude to use the agency's repositories.

Claude Tag's **How should Claude work in channels with guests** setting, on each channel page's **Advanced** tab, has a value for each. **Channel only** lets Claude reply with channel-only access while a guest is present. Bundles (credential sets), connections, repositories, and instructions from the workspace or organization drop away, but the channel's own instructions still apply. That suits the client.

**Full access**, which only an Owner can choose, applies bundles, connectors, and instructions from the workspace and the **Slack** page, plus repositories, memory, and skills. Even then, Claude won't search the workspace or read other channels. Under every value, guests can read what Claude posts there.